**Enterprise IP allowlist limitation: tasks in progress**

One limitation of the Claude Enterprise IP allowlist, the beta feature that restricts covered apps to listed IP ranges, concerns chats where Claude is busy. If the user becomes blocked while Claude is working on a task in a chat, that task can continue for up to 24 hours. The user, meanwhile, has no way to open or control the chat from outside the list.